A connect token paired with either a setup token or a TLS private key is enough for an attacker to run a proxy that Anthropic trusts on a Claude Enterprise MCP tunnel. Guarding both tokens and the private keys is the organization's duty, not Anthropic's, and the organization does it with its own secrets-management controls. A suspected compromise has to be reported as well, and that notice goes to the organization's Anthropic account team.